**Exercise with solution: screening a feature request list**

**Problem.** A team ships a journaling app on the iOS 27 beta. It calls Claude only through Claude for Foundation Models, the beta Swift package that serves Claude through Apple's Foundation Models framework. Mark each request as possible, impossible or undecided through the package.

(a) Halt output at the marker `END` with a stop sequence.
(b) Opt in to a Claude API beta feature by setting its beta header.
(c) Count a prompt's tokens before sending it.
(d) Submit 200 entries for tagging as a batch.
(e) Store attachments with the Files API.
(f) Use some Messages API feature that is not among the package's named exclusions.

**Solution.** The test is the same each time: can Apple's Foundation Models provider protocol represent the feature?

Requests (a) and (b) are impossible. Stop sequences and beta headers have no place in the protocol, so the app cannot set them.

Requests (c) and (d) are impossible as well. The package offers neither token counting nor batch processing, again for lack of a representation in the protocol.

Request (e) fails on the same ground, since the Files API cannot be reached through the package.

Request (f) is undecided. The named exclusions are prompt caching controls, stop sequences, batch processing, the Files API, token counting and beta headers, and they illustrate the rule without exhausting it. A feature's absence from those six does not prove support. It is available only if the protocol can express it.

**Common error.** Marking (f) as possible treats the six names as a complete inventory. For direct Messages API access in another language, the team can use the Client SDKs.